**Changing on-screen text without changing the transcript**

Swapping the assistant text that Claude Code shows on screen for different text is something a hook can do, and the effect stops at the display. The session transcript still records the original wording, and Claude continues to work from the original as well. The replacement string is returned as `hookSpecificOutput.displayContent` by a hook on the `MessageDisplay` event.